`getTimeout()` and `getResource()` can no longer be found when a craft brewery's Java tasting-notes generator compiles against v3 of the Anthropic Java SDK, the version for Claude API version `2026-10-21`. Fixing the names alone is not enough, because six getters changed in two ways: they lost the `get` prefix, and they now return an `Optional` where v2 returned the value itself or `null`.

On `FoundryBackend`, `getResource()` became `resource()`:

```java
// v2
String resource = backend.getResource();

// v3
Optional<String> resource = backend.resource();
```

The other five are on `RequestOptions`. `getResponseValidation()`, `getTimeout()`, `getFollowRedirects()`, `getFallbackState()`, and `getOpenTelemetry()` are now `responseValidation()`, `timeout()`, `followRedirects()`, `fallbackState()`, and `openTelemetry()`. At each call site, the developer renames the method, changes the variable's type to an `Optional`, and replaces any null check with a presence check.